**`/mcp` server pages in Claude Code**

The `/mcp` command in Claude Code shows a page for each MCP (Model Context Protocol) server. Claude Code 2.1.327, released November 17, 2026, gave local, remote and agent servers one shared layout for these pages and made the menus end in Back. It also removed the numbers from actions outside screen reader mode, so actions are picked with the arrow keys and Enter.